An internal dashboard at a podcast network does two chores each morning. It asks the API which Claude models exist, to fill a dropdown, and it pulls yesterday's spending into a chart. The network has started using Claude in Amazon Bedrock, and the developer plans to aim the dashboard at `bedrock-mantle`.

Neither chore can be done there. The Models endpoint and the Usage and Cost endpoint are unavailable on `bedrock-mantle`, and so are Message Batches, Admin and Compliance. The Messages API at `/anthropic/v1/messages` is supported, so summarizing episodes still works.

For the dropdown, the developer can keep a list of model IDs, which carry an `anthropic.` prefix on this endpoint, such as `anthropic.claude-sonnet-5` and `anthropic.claude-haiku-4-5`. For understanding usage patterns, Claude in Amazon Bedrock emits logs to CloudWatch and CloudTrail.